**Sending the key and version when requesting project details**

A request for one project's details from the Claude Compliance API can carry the compliance API key as a Bearer token, next to a version string:

```bash
curl https://api.anthropic.com/v1/compliance/apps/projects/$PROJECT_ID \
    -H 'anthropic-version: 2026-10-21' \
    -H "Authorization: Bearer $ANTHROPIC_COMPLIANCE_API_KEY"
```

Here the key travels in the `Authorization` header and the value `2026-10-21` travels in `anthropic-version`. This call to the "Get project details" endpoint leaves out the other header that the endpoint lists, the optional string header `x-api-key`.